**Q: Can you give me a concrete example of Athena Intelligence replacing another vendor's platform?**

Anthropic's case study describes a Fortune 500 company whose legal, HR and finance teams had invested millions in competing platforms that couldn't deliver insights from fragmented legacy systems. In four weeks, Athena Intelligence deployed a custom workflow solution, multi-department KPI dashboards and a CEO productivity agent. This replaced a competing platform that had required 12+ months of implementation. The CEO productivity agent produces a daily executive briefing by pulling simultaneously from email, calendar, CRM and financial reporting systems, and it was configured through natural language prompts rather than custom code.